Custom subagents in Claude Code suit cases where the same kind of subagent keeps being requested, such as a security reviewer, a test writer or a docs proofreader. Anthropic's guide says they work best when a specialist should be available for Claude to delegate to automatically, when the work benefits from a tightly scoped system prompt and restricted tools, or when the configuration should be shared across a team or reused across projects.